`publicInternet`, combined with `egress.clusterCIDRs` and `egress.cmaServer`, keeps the egress default that self-hosted Claude Managed Agents had on Kubernetes in 0.14.0 and earlier. A deployment that relied on that default must write the choice down in all of its sandbox values files when it upgrades, because `helm upgrade` now requires the setting. The key that takes this value is `egress.mode`.